**Writing my own driver with scripting left off. Is there still a route to code running in the page?**

Yes, through `navigate`. In Claude's browser toolset (beta, Python and TypeScript SDKs), navigating to a `javascript:` URL executes script in the current page whether or not `javascript_exec` is enabled.

Your `confirm` callable, the approval hook that runs before each call, won't spot it by name. It receives the call as a plain `navigate`, so a callable that asks only about `javascript_exec` and `file_upload` approves it.

Refusing `javascript:` URLs is the driver's responsibility. In Anthropic's example setup, the URL policy, which checks the URL of each `navigate` call, rejects them before `confirm` is reached. If you write your own policy and driver, make sure that scheme is refused.